Nobody at a twelve-person landscape design practice has ever created an Admin API key, and a surveyor's tablet was taken from a van this morning. The part-time developer assumes nothing can happen until a script exists.

In Claude Enterprise, an owner can act without a key. After signing the person out of the identity provider (the login service) or disabling their account there, the owner opens the Members page of claude.ai organization settings and uses the **Sign out everywhere** action. It stands in for the API steps: the email lookup and the beta `POST /v1/organizations/users/{user_id}/sign_out` request, including its error handling.

One exception applies if the missing tablet belongs to the owner. The action can't be used on the owner's own account. Owners sign out their own sessions from their account settings in claude.ai.